How you answer a message from Anthropic in the Safety Cases API (beta, part of the Compliance API) depends on its kind. When Anthropic wants a response, the kind is `response_requested`, and the reply is a response to the Safety Case itself. When Anthropic asks something, the kind is `question`, and the reply goes through your Anthropic account team. A third kind is `warning`. These messages can cover one case, several, or the whole organization, and can set a deadline. They are called Safety Notices, and the kind is in `kind.type`.